**Changing a message's role in the Claude PHP SDK**

*I've always passed the `Role` enum to `withRole()` to turn one message into another kind, and I use enum cases in my message arrays too. Still fine?*

Only partly. With the PHP SDK for Claude API version `2026-10-21`, `withRole()` accepts just the string, and handing it a `Role` case makes PHP throw a `TypeError`. When a message needs a different role, build the class for that role, such as `AssistantMessageParam` for an assistant message.

Arrays are more forgiving. An array whose `'role'` is a `Role` case continues to work when it runs, but PHPStan now reports it. Write the string, such as `'user'`, in its place.